**Q: Our Bedrock account lives in GovCloud. I assumed the direct Bedrock option for the Claude Office add-ins works in any AWS region, so can I just point it there?**

That assumption is wrong for GovCloud. Bedrock direct, the connection path on which Claude's Office add-in calls Amazon Bedrock without intermediaries, does not support AWS GovCloud (US) regions.

An alternative is the LLM gateway path, where the add-in's requests route through a gateway that your organization operates and on to the provider you choose. That alternative carries a caveat you should weigh before committing to it: Anthropic has not tested a gateway with Amazon Bedrock in GovCloud. The gateway is an option to consider for Claude for M365 in that environment, not a combination that Anthropic has verified.